**Are `input_examples` just documentation for humans, or do they fix anything?**

*I've always skipped that field in my Claude API tool definitions.*

They fix real problems. Adding `input_examples` to a tool definition makes the tool's intended use concrete for Claude, and that helps in three situations:

- Claude never calls the tool, and its schema is overly generic. Also check your tool list for duplicate names, since a name collision produces the same symptom.
- Claude calls the tool with the wrong parameter types because the schema is ambiguous. Adding `strict: true` is the other fix, provided the schema is in strict mode's supported subset.
- Claude sends values that aren't in your enum. Here the examples should show valid choices, and shrinking the enum is the other option.